**Removed the budget on my Managed Agents session, and one workflow run is still paused. Bug?**

*Two runs picked up again. The third, which I had interrupted earlier, didn't move.*

That matches how Claude Managed Agents (beta) behaves. Removing a session's budget, or raising it above the consumed list cost, resumes the work that the budget paused. As that work resumes, the session emits one `workflow_run.status_running` event for each workflow run that the budget had paused, so your two resumed runs each produce that event.

A run that an interrupt paused is a different case: it stays paused after the budget change. When you count `workflow_run.status_running` events following a budget change, expect them for the budget-paused runs only, and don't wait on one for the interrupted run.